**`web_search_requests`: the priced count in `server_tool_use`**

`web_search_requests` (`webSearchRequests` in Java and PHP, `WebSearchRequests` in C# and Go) appears under `server_tool_use` in the `session.usage` event of Claude Managed Agents (beta). Each request that it counts is priced into the session's list cost, at $10 USD per 1,000 searches. Its neighbor `web_fetch_requests` (`webFetchRequests` in Java and PHP, `WebFetchRequests` in C# and Go) reads `0`, as web fetch requests have no per-request charge and aren't metered.